**Breaking spend out by every value of a tag**

*Projects tagged by `department`. Want a row per department. Usage and Cost Analytics API. Syntax?*

Group by the tag:

```
group_by[]=tags.claude_project[department]
```

You get one row for each value of the `department` tag. Only the key in the final brackets is yours to change, and `claude_project` stays as written.

Watch the character after `tags`. A group-by value starts with `tags.`, while a filter, which narrows the report to a value you name, starts with `tags[`, as in `tags[claude_project][department][]=legal`. A filter's key and value go in the URL and can show up in request logs. Grouping by project tag is in beta under the header `analytics-usage-cost-2026-08-24`, and it's subject to limits on range and number of tags.